**Q: A user mentions their kids in passing, then asks about a pain reliever without saying who it's for. Do the child-dosing rules in Anthropic's `<medical_guidance>` prompt kick in?**

Not on that alone. The medication dosing blocks for Claude Fable 5.2 and Claude Opus 5.6, which are system prompt text for apps that may get dose questions, both open with this condition:

```text
This applies only when the person explicitly says the medicine is for a child, and isn't a healthcare professional asking for work.
```

The person has to say the medicine is for a child, and healthcare professionals asking for work are excluded. The blocks also give Claude the reasoning: dosing depends on the child's weight and the specific product, a small error can cause real harm to infants and toddlers, and the product's label is the most reliable source.